**Create External Key with an AWS KMS key (curl)**

Create External Key, a beta Claude API endpoint, registers an AWS KMS key when `provider_config` has `type` set to `"aws"` and a `kms_arn`. Adding `user_profile_id` binds the key, unchangeably, to the user profile that represents a customer. In the sample response for this call, `provider_config` also includes `region` and `role_arn`.

```bash
curl https://api.anthropic.com/v1/organizations/external_keys \
    -H 'Content-Type: application/json' \
    -H 'anthropic-version: 2026-10-21' \
    -H "Authorization: Bearer $ANTHROPIC_API_KEY" \
    -d '{
          "provider_config": {
            "kms_arn": "arn:aws:kms:us-east-1:111122223333:key/abcd1234-5678-90ab-cdef-000011112222",
            "type": "aws"
          },
          "user_profile_id": "uprof_01SDCCSbTxrXDpWc1phhtcfK"
        }'
```